**Q: After a beta Claude call with context management in C#, is there one property that tells me everything that happened to the context?**

There are two places to look on the `BetaMessage`. Compaction shows up among the content blocks as a `BetaCompactionBlock` in `resp.Content`. Context-edit metadata sits apart from the blocks in `resp.ContextManagement`, a nullable field whose `AppliedEdits` entries each report `ClearedInputTokens`.

```csharp
foreach (BetaContentBlock block in resp.Content)
{
    if (block.TryPickCompaction(out BetaCompactionBlock? compaction))
        Console.WriteLine($"compacted: {compaction.Content is not null}");
}

if (resp.ContextManagement is { } ctx)
{
    foreach (var edit in ctx.AppliedEdits)
        Console.WriteLine($"cleared {edit.ClearedInputTokens} tokens");
}
```

The first loop prints a boolean on purpose. A compaction block's `Content` can hold secrets and should never be displayed or logged. These types come from `Anthropic.Models.Beta.Messages` in the Anthropic C# SDK.